Dash Security is a Claude Compliance API integration that provides real-time, intent-aware monitoring and policy enforcement over Claude Enterprise conversations. It detects sensitive-data exposure, prompt injection, and risky behavior. By extracting conversational intent, Dash understands what users are actually doing with AI and distinguishes real threats from false positives and benign activity. A Dash Security setup guide covers connecting the integration.